**Q: Refusal category on a beta message, Anthropic C# SDK 13.25.0. How do I get it?**

Pick the refusal out of `StopDetails` first, then read `Category` from it:

```csharp
message.StopDetails?.TryPickRefusal(out var refusal) == true ? refusal.Category : null
```

The extra step is needed because version 13.25.0 of the Anthropic C# SDK (2026-12-22) made `StopDetails` on beta messages return the `BetaStopDetails` union, a value that can hold one of several types. The expression gives you `refusal.Category` when `TryPickRefusal` returns true. It gives you `null` when `StopDetails` is null or isn't a refusal. If this code lives in a library that was built against an earlier SDK version and reads `StopDetails` on a beta message, rebuild the library, or it throws `MissingMethodException`.